**Why your phone shows only uncommitted changes, or a whole branch**

While following a local Claude Code session from another device, you may see just your uncommitted edits. That is expected when the git repository has a remote called `origin` and the current branch is either the default branch or one with no commits ahead of it. You see more on a branch that split from the default branch and has commits ahead: everything changed since the split, along with uncommitted edits. This view is the diff pane that Remote Control provides on connected devices for sessions inside a git repository.